**Q: Why can't I turn off Haiku for our Claude Enterprise org?**

Haiku models can't be disabled. Claude Enterprise model access settings, which control the Claude models that members are allowed to use, keep Haiku models available to every member at all times. The reason is to guarantee a fallback: whatever else is switched off for the organization or left out of a custom role, each member still has at least one model to use. Plan your restrictions around the other models, because Haiku models will remain available to everyone in the organization.